The dog-walking marketplace's route planner works, so nobody has questioned its request handler, which defines Claude's model, instructions and tools anew whenever a walker taps "plan my day". A new hire wonders whether repeating that registration does any harm.

It does. In Claude Managed Agents (beta), `agents.create()` makes a persisted, versioned config, and calling it on every invocation is an anti-pattern with three costs:

1. Orphaned agents accumulate, because each one is used once and left behind.
2. Every run pays the create latency and gains nothing from it.
3. Versioning is defeated, so rolling back a bad change or A/B testing two versions no longer works.

The repair is to call `agents.create()` once in a setup step and persist the returned ID. The handler then loads that ID and calls `sessions.create()`, which starts one run. Later behaviour changes update the existing agent.